Every Claude API request made on behalf of an end customer, meaning a customer who uses Claude through your product or platform, travels with an identifier for that customer. You don't make up this value. Anthropic issues it when you create a profile for the customer, and it contains none of the details you supplied. This opaque value is the user profile ID.